**Need more verbose logs from `mcp-proxy`. Is there a `verbose` or `trace` option?**

Neither value is accepted. The setting you want in the Claude Enterprise MCP tunnel stack is `log_level`, which takes `debug`, `info`, `warn`, or `error` and defaults to `info`. For troubleshooting, use `debug`:

```yaml
log_level: debug
```

Put the line under `gateway.config` in `values.yaml` on Helm, or in `config/mcp-proxy.yaml` on Docker Compose. Spell the key exactly, because `mcp-proxy` doesn't start when its configuration holds an unrecognized key. If the install is already running, apply the change after you edit the file.